**Endpoint equivalence for MCP server URLs**

Endpoint matching, which Claude Code uses to spot plugin-provided Model Context Protocol (MCP) servers and claude.ai connectors that duplicate another server, ignores three differences in URL spelling: the letter case of the scheme or host, the scheme's default port (such as `:443` on `https`), and a trailing slash. Other differences count. A different path, query string, userinfo or non-default port makes two separate servers.